Authors of Claude Code mods got two kinds of help in version 2.1.290. For drawing code, an editor can now list the theme colors a mod is able to name, because the plugin hooks typings gained the types `ThemeKey` and `Color`. For checking which gating-site hooks have a `.catch` and which lack one, each such hook a mod registers is now listed, under the key `gatingHooks` in `--json` output, by the command `claude plugin validate`.